**A teammate told me the C# SDK for Claude throws one generic exception for everything, so I can't tell a network outage from a rejected request. Is that true?**

That's mistaken. The Anthropic C# SDK separates those two cases by type. If your request reached the Claude API and the API answered with an error response, you get `AnthropicApiException`. If the SDK couldn't connect to the API at all, you get `AnthropicIOException`. Your teammate may be thinking of `AnthropicException`, which is the base class that both of these, and the SDK's other exceptions, extend. Catch the specific types first and the base class last:

```csharp
try
{
    var message = await client.Messages.Create(parameters);
}
catch (AnthropicApiException) { /* the API returned an error response */ }
catch (AnthropicIOException) { /* no connection to the API */ }
catch (AnthropicException) { /* any other SDK exception */ }
```